**Design note: running tools safely in a streaming Claude application**

*Context.* Our agent streams responses from the Claude Messages API, and some of its tools change state, for example by writing a file. One proposal was to start a tool as soon as its call has streamed in.

*Risk.* Safety classifiers check each response during streaming and may stop it over a possible policy violation, an outcome known as a streaming refusal. A refusal can arrive after a tool call has already been streamed. Running the tool immediately could therefore carry out an action from a response that ends up refused.

*Decision.* Tools that change anything wait until the stop reason is known. The handler reads it from the `message_delta` event. On a refusal, `stop_reason` is `"refusal"`, the same event carries `stop_details` with `category` and `explanation`, and `message_stop` follows to end the stream. In that case the handler skips the state-changing tool and discards any text it displayed.

*Where else this applies.* Acting on partial output is one of four situations in which streaming refusals matter. The others are showing text to users as it arrives, continuing a conversation after a stream stopped early, and following the events of a Claude Managed Agents session. Our agent does the first two of those as well, so its display and history code also check for refusals.

*Cost.* Skipping the tool doesn't cancel the charge for the request. A mid-stream refusal bills the input plus the output produced before the stop.